**Screening uploads for synthetic pictures with Claude**

A team that wants to flag fake or synthetic photos might consider sending each one to Claude Sonnet 5.6 with the question "Was this made by AI?" That design is unsound, since neither this model nor any other Claude model can tell whether an image came from an AI system, and an answer it offers could be wrong. Synthetic-image detection is a task that Claude vision should not be trusted with.